Step 1 of `/scaffold-commerce-agent`, a command in the commerce-builder Claude Code plugin, has Claude find the reference code and read it before writing anything. The current repository counts as the reference when this file exists in it:

```
shopping-agent/core/shopping_agent/backend.py
```

If the file is missing, Claude is told to use a local clone, or else to clone `https://github.com/anthropics/commerce-agents.git` under `/tmp`. It also notes the tag or commit of the reference so that the plan played back to the user can list it.